A physicist running the Claude Science desktop app on a remote Linux server approved the login in her laptop's browser, but the app's sign-in screen stayed where it was. The sign-in couldn't return through the SSH tunnel.

When the app is in a browser tab or is the Windows app, and it doesn't continue after browser approval, signing in with a code is the fix:

1. On the Claude Science sign-in screen, select **Paste code instead**, then **Open on web**.
2. Approve access in the browser and copy the whole code the page shows.
3. Paste the code into Claude Science. Select **Continue** if the sign-in doesn't proceed on its own.

These steps belong to the old standalone app, which has closed. Access ended December 16, 2026, or January 8, 2027 for Enterprise, and Claude Science is now in Claude.